**What the neighbors on the node will lose**

A veterinary booking platform runs reminder-drafting sessions on self-hosted Claude Managed Agents on Kubernetes. One suspect sandbox pod still shows `Terminating` after the developer ended its processes and force-stopped its work item. Other clinics' sessions share that node.

The stuck pod's code can still run, with no time limit if its node isn't `Ready`. Powering off the node's machine stops it, at a cost to everything else there:

- The node's other pods end too.
- Their commands can run again.
- All the node's sessions wait until the node is repaired or deleted.

If he can't wait, he powers off the machine, and he deletes the node only after that. Whichever way he decides, he then revokes and replaces each credential that the sandbox could read.